The InvokeModel restriction and the AWS GovCloud exclusion for Resumable Messages have different scopes. Resumable Messages are the Messages API beta that lets a long Claude turn pause and finish in a later request. The rule that requests go through InvokeModel only, not Converse, is noted for Amazon Bedrock (bedrock-runtime). The GovCloud exclusion is wider: it's noted for Amazon Bedrock (bedrock-runtime) and for Amazon Bedrock too.